In `anthropic.BetaSessionNewParams`, the `AsyncTools` field takes a union of type `anthropic.BetaManagedAgentsSessionAsyncToolsParamsUnion`. This is the Go SDK's setting for async tools in a Claude Managed Agents session. The minimal flow enables them by setting the union's `OfEnabled` variant in the params given to `client.Beta.Sessions.New`, so the choice is made as the session starts.

```go
AsyncTools: anthropic.BetaManagedAgentsSessionAsyncToolsParamsUnion{
    OfEnabled: &anthropic.BetaManagedAgentsSessionAsyncToolsEnabledParams{},
},
```